**Why Claude reads results, not commands, in an injected skill**

Claude can receive the working-tree status or a pull request diff directly inside a Claude Code skill's text, because certain commands are run and swapped for their output before the skill content reaches Claude. A line like the following is therefore read as the status it produces, not as an instruction to run git:

```yaml
- Status: !`git status --short`
```

Every placeholder written as an exclamation mark followed by a backticked command is handled this way. The mechanism, described in the claude-code-setup plugin's skills reference in anthropics/claude-plugins-official, is known as dynamic context injection.